Checking a Datadog API key, reading organization details and listing keys each call for a different endpoint. Listing API keys demands an admin application key and uses `GET /api/v2/api_keys`. The organization's ID and settings come from `GET /api/v1/org`. Confirming that a `DD-API-KEY` works can be done without any application key: `GET /api/v1/validate` answers `{"valid": true}`. The endpoint reference of the datadog-api skill in Anthropic's claude-tag-plugins repository lists all three under "Validation & org".